**Manual mode for testing channel permission relay**

Manual mode is what a Claude Code session needs when you test permission relay, the feature that lets a channel (an event-pushing MCP server) forward tool approval prompts to a remote user. After the session opens, press `Shift+Tab` repeatedly until the status bar reads `⏸ manual mode on`. Auto mode defeats the test: there the classifier decides the channel's `reply` tool call in your place, so no dialog appears for the remote side to answer. Channels are in research preview and require explicit enablement in Team and Enterprise organizations.